**Aiming a limit at one person, a team, or everyone**

Amara administers identity at a university research lab. One postdoc needs a personal spending ceiling, the interns need a team rule, and everyone else needs a default.

The Claude apps gateway spend limits API handles all three through the `scope.type` field:

- `user` targets one developer. Pass their OpenID Connect (OIDC) `sub`, the stable user ID the identity provider (IdP) assigns, as `scope.user_id`.
- `rbac_group` targets an IdP group by name, passed as `scope.rbac_group_id`.
- `organization` is the org-wide default.

For the postdoc, Amara's `POST` body to `/v1/organizations/spend_limits` looks like this:

```json
{"scope": {"type": "user", "user_id": "<OIDC sub>"}, "amount": "10000", "period": "weekly"}
```

The gateway accepts all three scope types, while Anthropic's public `POST` is user-only today.